**When to confirm calls in an async Managed Agents session**

Respond to an approval request at the moment its `agent.tool_use`, `agent.mcp_tool_use`, or `agent.custom_tool_use` event shows up with `evaluated_permission: "ask"`, using the ID on that same event. This is the approach for Claude Managed Agents (beta) sessions that have async tools. A client that holds its answer until the session reports being idle could wait for a signal that is never sent, because such sessions might not emit `session.status_idle` at all.